A platform team at an online travel agency keeps a dashboard listing every change to where its Claude trace data is exported. Older rows show full addresses with paths. Newer rows stop at the hostname, and someone has filed a parser bug.

The parser is fine. The dashboard reads the Activity Feed of the Claude Compliance API, and that feed changed on December 16, 2026. Two activity types are affected:

```
platform_telemetry_destination_created
platform_telemetry_destination_updated
```

They now record only the scheme, the host, and any port of each destination URL, for example `https://collector.example.com`. Activities recorded before the change keep the whole URL, which explains the mix of long and short addresses.

To line up old and new rows, the team should compare them on scheme, host, and port. Two destinations that differ only in their path look the same in newer activities.